**Decision Guide: Which Dash Tool Fits the Task**

The Dash plugin, listed in the Claude marketplace, gives Claude direct access to a user's documentation library in Dash, a macOS browser for API documentation. Dash groups that documentation into docsets, meaning documentation sets such as Swift, Python or Docker. The plugin exposes exactly four tools, and each one answers a different need.

*You want to know what documentation is available.* The tool for this is `list_installed_docsets`, which reports the docsets installed in Dash.

*You are looking for a topic, function or example.* Use `search_documentation`. Its search covers documentation and also code snippets.

*You need the whole text of a page.* That is the job of `load_documentation_page`, which loads a full documentation page.

*You want full-text search on one docset.* Turn to `enable_docset_fts`. It enables full-text search for specific docsets, so it applies to the docsets you choose.

Before relying on these tools, it helps to confirm two things about your setup: that you use Dash, the macOS application whose library the plugin reads, and that the plugin has been added to Claude from its marketplace listing, which offers an "Add to Claude" link. With both in place, browsing and searching your Dash documentation can happen inside Claude.